**Q: I hardcoded the path to an installed Claude Code plugin in a script, and after an update it no longer matches. Where do installed plugins actually live?**

Claude Code keeps one directory per installed version of a marketplace plugin:

```text
cache/<marketplace>/<plugin>/<version>/
```

That path is relative to the plugins root, `~/.claude/plugins` unless you set `CLAUDE_CODE_PLUGIN_CACHE_DIR`. `<plugin>` is the marketplace entry name, and `<version>` is the resolved version.

`${CLAUDE_PLUGIN_ROOT}` points at this directory. Since the version is part of the path, the path changes with every version, which explains your mismatch. Some plugins load in place instead of from a cached copy, such as relative-path plugins in a marketplace added from a local path.